**Enabling a web tool is only half the setup**

Turning on web access for an agent in Claude Managed Agents starts in the agent config, for instance with this toolset entry:

```yaml
configs: [{name: web_fetch, enabled: true}, {name: web_search, enabled: false}]
```

When the environment uses `limited` networking, a second step follows. The sites that the agent needs to read must be named in the environment, and with no hosts named at all, `web_fetch` comes back without a page (and `web_search`, if enabled, without results). The place to name those sites is `allowed_hosts`.